# Glossary: compaction terms for the Claude tool runner

These entries cover the tool runner in the TypeScript and Ruby SDKs for Claude API version `2026-10-21`.

**Client-side compaction.** The tool runner's former way of summarizing a conversation, which needed an extra request from the client. Both SDKs remove it in the upgrade.

**Server-side compaction.** The replacement. The Claude API summarizes the conversation internally, so the client no longer sends that extra request.

**`compact-2026-01-12`.** The name of the beta. It is written with hyphens and goes in the `betas` list.

**`compact_20260112`.** The edit type. It has one underscore, an unbroken date, and belongs inside `context_management.edits`. It resembles the beta name but is a separate identifier with a separate place in the request.

**Trigger.** The part of the edit that sets the token threshold. Its type is `input_tokens`, and its `value` must be 50,000 tokens or more.

**Threshold-based compaction.** Automatic compaction at the trigger's value. In TypeScript it requires the beta and the edit together:

```typescript
const runner = client.beta.messages.toolRunner({
  // ...
  betas: ["compact-2026-01-12"],
  context_management: {
    edits: [{ type: "compact_20260112", trigger: { type: "input_tokens", value: 100_000 } }]
  }
});
```

**`pause_after_compaction` and `instructions`.** Two more options of server-side compaction. The second takes custom instructions.

**Manual compaction.** Compaction at a moment that your code chooses, as an alternative to a token threshold. TypeScript code calls `runner.compactBeforeNextTurn()`, and Ruby code calls `#compact_before_next_turn` on the runner.